Fatima maintains a kiosk application for a public library, where author talks are joined over Zoom on Windows machines. She wants her code to be told whenever new text arrives or a setting changes, and she asks a colleague what to build first.

The Zoom plugin, a partner-built Claude plugin in Anthropic's knowledge-work-plugins repository, answers this in its Windows captions guide. Step 1 is to implement a caption event listener: a class that derives from `ZOOMSDK::IClosedCaptionControllerEvent` and overrides its virtual callbacks. The example names the class `ClosedCaptionControllerEventListener`. Abridged, it looks like this:

```cpp
class ClosedCaptionControllerEventListener 
    : public ZOOMSDK::IClosedCaptionControllerEvent {
public:
    virtual void onAssignedToSendCC(bool bAssigned) override;
    virtual void onCaptionStatusChanged(bool bEnabled) override;
};
```

The full example overrides thirteen callbacks, covering messages, status changes, requests and errors. Fatima's class is the type of object that `SetEvent(IClosedCaptionControllerEvent*)` on the caption controller accepts.